Should an argument section in a legal brief open with the rule or with the facts? The usual answer is the rule, with the caveat that a particular house style may order things differently. That is the default given to Claude by brief-section-drafter, the skill in Anthropic's claude-for-legal litigation-legal plugin that drafts brief sections for attorney review. The skill loads the house style, along with the case theory, from the plugin's configuration file before it begins drafting.